Prompting for parallel tool use works on all Claude models and raises the likelihood that Claude returns several tool calls in a single response. The Claude API offers two places to put such targeted wording. One is the system prompt. The other is a specific user message, for instance one asking to check the weather in Paris and London simultaneously.